# Note to a New Administrator: Your First Pass Through the Verification Portal

Welcome aboard. You're taking over our Claude Platform setup. Anthropic has approved our application for Enterprise Frontier Safeguards (EFS), which is in beta, and for now we want only one thing from it: the data retention exemption. It lets an organization that already has Legacy zero data retention (Legacy ZDR) use supported Covered Models, meaning models that require data retention, under Legacy ZDR. It doesn't turn Legacy ZDR on.

Before you sign in, ask each team who really uses its organization, and compare the replies with the EFS setup guide's definitions of internal use and customer use. Answer by real use, even where another answer looks more convenient. We can't reverse **Customer use** ourselves.

Then go to the Verification Portal at portal.anthropic.com. Under **Programs**, open **Enterprise Frontier Safeguards** and click whichever setup button appears, for example **Finish setup**. The prompts ask two things about each organization: how it's used, and whether it processes PHI (protected health information). When the terms come up, pause. That screen is where a company either accepts or finishes without them.

We're finishing without them, which is the route for a company that needs the exemption alone. Click **Finish without terms**. If no such button exists, click **Cancel**. With either one, the use that you marked for each organization is kept, and we can still accept the terms another day. Neither button creates a new organization, so don't expect one to appear.

Our eligible organizations marked **Internal use** then get the exemption. One with HIPAA readiness turned on would not be covered.